A wealth advisor at a mid-sized firm spends the first hour of most mornings building reports just to answer simple client questions. She already uses Claude for drafting emails and wonders whether she could type a question in ordinary words and get an answer drawn from her firm's own portfolio records.

Addepar MCP is built for that. It is Addepar's MCP connector, listed on the Claude marketplace under the line "Bring Addepar portfolio intelligence into Claude." The connector brings portfolio data and intelligence into Claude, so investment professionals can ask questions in plain language and receive answers grounded in their firm's Addepar data. Because her firm keeps its portfolios in Addepar, she can add the connector from the marketplace listing with the "Add to Claude" button and then ask her questions in Claude.